**Newer responses after a `thread_` error**

A `thread_` error is one whose `error_code` starts with `thread_`, returned for a continue request on a Claude API message thread. With Resumable Messages enabled (beta, header `resumption-2026-10-08`), working through such an error may give you a newer response. Handle that response as the next response of the turn. If it paused, its resumption token is the one to use from then on.